Suppose your platform team operates a Kubernetes cluster, and your Claude Enterprise organization has been granted access to MCP tunnels. The goal is a working path from claude.ai to a private Model Context Protocol (MCP) server. That takes a deployment of the tunnel stack into the cluster, followed by a trial tool call made from Claude, since only Claude can send requests to the tunnel domain. For Kubernetes, the tool that you deploy the stack with is Helm.